`gcp_project_id`, `google_client_id` and `google_client_secret` remain required in the Claude Office add-in manifest after `gcp_base_url` is added to route the Vertex AI direct connection through an organization's gateway. `gcp_project_id` holds the Google Cloud project ID, and users continue to sign in with Google on this path. `gcp_region` also keeps its role. It holds the Vertex AI region, or `global`, and fills the `<region>` segment of the request path:

```
<gcp_base_url>/projects/<project>/locations/<region>/publishers/anthropic/models/<model>:rawPredict
```